`cache_read_input_tokens`, checked on the first real request, shows whether a warmed Claude API prompt cache entry was read. The check matters for extended-thinking traffic (`thinking.type: "enabled"`, accepted only on Claude 4.6 and earlier models and on Claude Mythos Preview). A `max_tokens: 0` pre-warm has to be sent without that setting, so it differs from the requests that follow. Whether it still helps depends on where the model renders the thinking configuration in the prompt, and that location is not documented per model.